**A final verdict free of the coding session's assumptions**

A session that wrote some code carries the assumptions behind that code. One way to keep them out of the last check is to run that check in a new context window after the Claude session considers the task finished. Claude Academy's AI-native SDLC playbook calls this arrangement a verifier subagent. Repeated checking during the task itself, where Claude runs tests or builds however often the work demands, goes by a different name, the feedback loop, and the two should not be confused.